# Self-check: tool input types in the TypeScript Agent SDK

These questions concern the types for built-in Claude Code tools, exported from `@anthropic-ai/claude-agent-sdk/sdk-tools`.

**Which `BashInput` field is mandatory?**
Only `command`. The `Bash` tool runs Bash commands and optionally takes `timeout` in milliseconds, `description`, `run_in_background` and `dangerouslyDisableSandbox`.

**After `cd app` and `export MODE=test`, what does a later `Bash` command see?**
The working directory carries forward, including into later turns of a multi-turn session, within limits on which directory changes persist. The exported `MODE` does not survive.

**What is the smallest valid `AgentInput`?**
An object with the strings `description` and `prompt`. It can add `model` (`"sonnet"`, `"opus"`, `"haiku"` or `"fable"`), `effort` (`"low"`, `"medium"`, `"high"`, `"xhigh"` or `"max"`), `isolation` (`"worktree"` or `"remote"`), `subagent_type`, `name` and `run_in_background`. The deprecated `team_name` is ignored.

**`MonitorInput` shows `timeout_ms` as required. Does a call without it fail?**
No, it validates. The type marks it required because the schema supplies the default. The other fields are `description`, the optional string `command` and the optional `ws` object with `url` and optional `protocols`.

**Which members of the `ToolInputSchemas` union cover MCP, tasks and cron?**
MCP has `McpInput`, `ListMcpResourcesInput`, `ReadMcpResourceInput`, `ReadMcpResourceDirInput` and `RefreshMcpToolsInput`. Tasks have `TaskCreateInput`, `TaskGetInput`, `TaskListInput`, `TaskStopInput` and `TaskUpdateInput`. Cron has `CronCreateInput`, `CronDeleteInput` and `CronListInput`.

**What other members does the union include?**
Plan mode and worktrees contribute `EnterPlanModeInput`, `ExitPlanModeInput`, `EnterWorktreeInput` and `ExitWorktreeInput`. The union also has `ArtifactInput`, `ProjectsInput`, `PushNotificationInput`, `RemoteTriggerInput`, `ReportFindingsInput`, `ScheduleWakeupInput`, `ShowOnboardingRolePickerInput` and `WorkflowInput`, among others.